At an architecture firm, the office systems administrator is tired of seeing Claude Tag conversations that nobody has touched in ages, and he has no wish to hunt them down by hand. Because the firm has an Enterprise account, he can have the cleanup happen automatically, an option that Anthropic announced on December 4, 2026.

He opens Organization settings > Data and privacy and sets "Retention period for Claude Tag sessions." The setting can delete sessions that stay inactive longer than the period he chooses, and their transcripts go with them. The test is how long a session has been inactive. He should pick the period with care, since a deleted Claude Tag session can't be restored.